**Reading the three numbers in "Blocked by a spend limit" on Claude Enterprise**

*What do the three figures under "Blocked by a spend limit" mean? And can I find out who's locked out?*

On a usage-based Claude Enterprise plan, that area of Organization settings > Usage opens with three metrics:

- **Blocked right now** counts the users currently locked out because they reached a spend limit. Click it to see who they are.
- **Near their limit** counts the users approaching their spend limit.
- **Member-days lost this month** totals the days of blocked usage across your organization this month and compares that total with the same day last month.

Organizations without usage-based seats see only the blocked and near-limit counts.